**Replacing a first running result with the outcome**

A first running result is the immediate `status: "running"` answer to a slow call with async tools on the Claude Messages API. If Claude's next response is left out of `messages` and the work then finishes, the final result replaces that block alone, keeping an identifier such as the job ID.

Before:

```json
{ "type": "tool_result", "tool_use_id": "toolu_03", "status": "running", "content": "Job 58 started" }
```

After:

```json
{ "type": "tool_result", "tool_use_id": "toolu_03", "content": "Job 58: export complete" }
```

The API accepts one block with both texts, but still-running wording can lead Claude to call `wait` and not report the outcome.